`message.content` holds the content blocks of a Claude Messages API response in the Anthropic Python SDK, and each block has a `type`. Filtering for the type `"text"` and taking the first match with Python's `next` yields the answer. Here `message` is the object returned by `client.messages.create`, and `block.text` is the text of the selected block.

```python
print(next(block.text for block in message.content if block.type == "text"))
```